**Finance wants to know which account gets charged for Claude Code usage that runs through our LLM gateway. Our developers use gateway keys. Who pays?**

The owner of the credential that the gateway forwards upstream pays, and billing is per token. This holds for Claude Code traffic sent while a gateway credential variable or `apiKeyHelper` is active.

In practice the charge lands on an account such as your organization's Anthropic Console account. If the gateway routes to a cloud provider, it lands on your Amazon Bedrock, Google Cloud's Agent Platform, or Microsoft Foundry account, whichever the gateway sends requests to. Developers' claude.ai subscriptions aren't the credential on this traffic, and the subscriptions' usage limits don't apply to it.